**Q: I keep seeing "vaults" mentioned around Managed Agents. What are they actually for?**

A vault is the place where credentials are kept for your agents. In the Claude API's Managed Agents beta, it is defined as an object that stores credentials for use by agents during sessions, and its type name in the API is `BetaManagedAgentsVault`. If an agent needs credentials while a session is running, a vault is the resource meant to hold them. You create one with `POST /v1/vaults`, give it a `display_name`, and optionally attach `metadata`. The API answers with the vault object, including an `id` that begins with `vlt_`. Vaults belong to the beta, and the example requests carry the header `anthropic-beta: managed-agents-2026-04-01`.